**Store-level routes under `/v1/memory_stores`**

`/v1/memory_stores` has four routes that write to a memory store as a whole on Claude Models on Google Cloud (Anthropic managed), and each maps to a distinct IAM permission:

```
POST   /v1/memory_stores                            memoryStores.create
POST   /v1/memory_stores/{memory_store_id}          memoryStores.update
POST   /v1/memory_stores/{memory_store_id}/archive  memoryStores.archive
DELETE /v1/memory_stores/{memory_store_id}          memoryStores.delete
```

They create, update, archive and delete a store. Both `roles/claude.admin` and `roles/claude.user` include all four permissions, and `roles/claude.viewer` includes none of them.